Tomás is adding a constructor argument to one of the platform clients in the Anthropic Python SDK. A reviewer asks what happens to the client's credentials, and to his new argument, when a user makes a modified duplicate of the client.

According to the CLAUDE.md guide in anthropics/anthropic-sdk-python, each platform client handles this in the same way. It overrides `copy()`, and it sets:

```python
with_options = copy
```

It builds the copy with `self.__class__(...)`, or with `super().copy(...)`, which does the same thing. `AnthropicAWS` uses the `super().copy(...)` form. This override is how a platform client's own auth survives a copy.

The guide adds that a new client, or a new constructor argument, needs the same treatment. Tomás therefore has to carry his argument through the client's `copy()` as well as its constructor.